**We're on Microsoft Foundry now and may move clouds. Do Claude's progress updates travel with us?**

Yes, among the supported platforms, and they are in beta on each one. Progress updates are the notes that supported models, such as Claude Opus 5.6, write as `thinking` blocks before tool calls. They are offered on:

- the Claude API
- Microsoft Foundry
- Amazon Bedrock, including bedrock-runtime
- Claude Platform on AWS
- Claude Models on Google Cloud, both Anthropic managed and Google managed

If you land on bedrock-runtime, send the beta inside the request body:

```json
"anthropic_beta": ["thinking-display-updates-2026-08-18"]
```

The feature is also eligible for zero data retention (ZDR), although restrictions apply to Covered Models.